# Troubleshooting desktop extensions in a Claude Team or Enterprise organization

Desktop extensions are local MCP servers that members install in Claude Desktop. The allowlist is the organization setting that limits which ones they can install. It is off by default, although an organization's configuration can turn it on.

**Members can't install an extension we uploaded.**
Check whether the allowlist is on. With it off, an uploaded extension can be found in the directory. With it on, the upload must also be on the list. In **Organization settings > Connectors**, open the extension's three-dot menu, choose **See details**, then **Add to your team**, and look for **Extension added to allowlist.**

**A member can't install our `.mcpb` file.**
This is expected while the allowlist is on. Members can then install listed extensions from the directory only, and no extension from an `.mcpb` file. Upload the extension for the organization and add it to the list.

**Members lost extensions they needed after the allowlist went on.**
The list should be built before the allowlist is turned on. Add the missing extensions to the list.

**We deleted an uploaded extension, but it still runs.**
**Delete** in the three-dot menu, once confirmed, removes the extension from the organization. Copies that members already installed remain on their computers and continue to run while the allowlist is off.

**An administrator can edit the list but can't change the toggle.**
On Enterprise plans, a custom role with **Libraries** set to **Can manage** permits changes to the list only. Turning on the allowlist takes an Owner or, on Enterprise plans, a member whose custom role has **Owner access**.